**Q: Getting `-32601` when I call `tasks/result` on an MCP server. That's how you fetch a task's output, right?**

It was in the experimental tasks feature of the Model Context Protocol `2025-11-25` specification. The Tasks extension (SEP-2663, created 2026-04-27) removes `tasks/result`. Under protocol version `2026-06-30` with the `io.modelcontextprotocol/tasks` capability declared, a client that calls it MUST receive error `-32601` (Method Not Found), so the server is doing what is required.

Retrieve the outcome by polling with `tasks/get` instead. The extension's `Task` shape carries the task status, any in-progress server-to-client requests, and the final result or error.